**Q: What exactly goes out when a mod calls `$.model.fork`? And can the forked model edit files?**

In the Claude Code mods API, `$.model.fork({ prompt })` builds its request from the running session. It uses the session's model and the session's system prompt. The messages are the conversation so far, followed by your `prompt` as a user message. CLAUDE.md and other project context come along, just as they appeared in the conversation's last request.

On editing files: Claude's tools are present in the forked request, but the model can't call them, so a fork won't edit anything through those tools. Compare `$.model.complete`, which, given a text `prompt` without the `tools` or `from` option, runs on the `model` you pass and carries no tools, conversation history or project context.